**Briefing: Claude Docs links that open without a Claude account**

On Dec 14, 2026, Anthropic posted an entry in the Claude changelog, filed under the Artifacts feature, about sharing Claude Docs by link. The change concerns the sharing option called "Anyone with the link." Most new Claude Docs shared that way now open for people who do not have a Claude account.

*What changes for readers.* A person outside your organization who receives such a link can read the doc without creating an account first. The announcement applies to "most new" docs shared with this option, so it should not be read as covering every doc.

*Which plans have the option.* Sharing with Anyone with the link is available on four plans without a stated eligibility condition: Free, Pro, Max, and Ultra. It is also available on Team and Enterprise plans, but only on eligible ones.

*Who controls it in an organization.* Team and Enterprise plans add an administrative decision. The organization's Owners choose whether people can share with Anyone with the link. They make that choice with a setting called External sharing, which is found in Organization settings > Artifacts.

For a Team or Enterprise member, then, link sharing of Claude Docs depends on two things: the plan must be eligible, and the Owners must have allowed it through External sharing.